"Control" has a three-part meaning in the claude-code-playground Individual Contributor License Agreement (CLA) v2.2. It means (i) the power, direct or indirect, to cause the direction or management of an entity, whether by contract or otherwise, or (ii) ownership of fifty percent (50%) or more of the outstanding shares, or (iii) beneficial ownership of the entity. The agreement, made with Anthropic, PBC, uses this definition to decide which legal entities count together as a single Contributor.